**Q: Tool-heavy Claude app. Slow, burns tokens. Any pattern for cutting both?**

Try programmatic tool calling, abbreviated PTC. With PTC, Claude writes code, and that code calls your tools programmatically inside the code execution environment. The purpose of the technique matches your two complaints: it reduces latency and it reduces token consumption. For a walkthrough, the Claude Cookbook at platform.claude.com/cookbook has a recipe named "Programmatic tool calling (PTC)", written by Pedram Navid, dated November 2025, and listed in the Tools category. Keep in mind that the code execution environment is part of the approach, since that's where Claude's tool-calling code runs.